**Q: I wrote a little script that measures prompt length before anything is sent. It never generates a reply, so I ran it under our read-only role, and the token-count call was refused. Why?**

The read-only role doesn't include token counting. In Claude Models on Google Cloud (Anthropic managed), `POST /v1/messages/count_tokens` requires the IAM permission `messages.countTokens`. The read-only permissions are the ones whose verb is `get` or `list`, and `countTokens` is neither. Claude Viewer (`roles/claude.viewer`) consists of `get` and `list` permissions on workspace resources, so it lacks `messages.countTokens`, and Google Cloud returns HTTP 403. Among the predefined roles, `roles/claude.user` and `roles/claude.admin` have the permission. Moving the script to `roles/claude.user` fixes the call, and it also gives the script `messages.create`, the separate permission for sending messages.